Two identifiers exist for the same Google Cloud project, an ID and a number. A backend developer on a language-tutoring app has both in front of him and must pick one so that the tutoring agents' credentials go into Google's secrets service.

For a self-hosted Claude Managed Agents server, the right one is the project ID. Google Cloud Secret Manager is configured in the `secret_store` block of the settings file, with `type: gcp_secret_manager`, the `project`, and a `prefix` that is reserved for the server:

```yaml
secret_store:
  type: gcp_secret_manager
  project: my-project        # the project ID, not its number
  prefix: cma-server-prod--
```

The server then writes the secret of every new vault credential to that project under the prefix, and leaves only a reference in its database. Changing `project` or `prefix` afterward hides earlier secrets from the server until the old values are restored.